**Moving to Redis Cluster. Anything to change in the Redis session store I copied from the Claude Agent SDK for Python examples?**

Yes, look at how the keys are hashed. The Redis reference adapter builds its keys around a `{project_key}:{session_id}` prefix, which identifies the project and the session. On Redis Cluster, all keys that share that prefix should hash to the same slot.

To get that, wrap them in Redis `{...}` hash tags. This step applies only if you are using Cluster. Since the adapter is unpackaged reference code rather than part of the installed `claude-agent-sdk` package, you make the change in your own copy.